A caterer is filling in her site's settings and reaches a box for a short summary of each page. Her first draft mentions quality and fair prices, and she suspects it could describe any business at all.

That summary is the meta description. The content rewrite guide in the seo-ai-visibility skill, part of Anthropic's small-business plugin, says it should be under about 155 characters, read like a person, and contain a reason to click. Its example contrasts two versions for an HVAC company:

```
Bad:   Okonkwo Mechanical provides HVAC solutions to residential and
       commercial customers with quality service and competitive pricing.
Good:  HVAC repair, installation, and maintenance across Bergen County.
       Tune-ups from USD 89. Emergency service 7 days. Family-owned since 2009.
```

The good one names services, an area, a starting price and emergency availability. The caterer can swap her generic claims for equally concrete details of her own.